An accountant's bookkeeping agent works well for the first hour of a long reconciliation, then starts making more mistakes as the conversation grows. Her developer suspects the agent is holding too much at once. Anthropic's January 23, 2026 article "Building multi-agent systems: When and how to use them" treats this as one sign of outgrowing a single agent: if an agent routinely uses large amounts of context and its performance is degrading, context pressure may be the bottleneck.

Anthropic qualifies this in the same breath. Recent advances in context management, such as compaction, are reducing the limitation and allowing single agents to maintain effective memory across much longer horizons. Splitting into several agents typically costs 3 to 10 times more tokens, so the developer has reason to look at context management for the existing agent before redesigning the system.